"Parse the config file" is the correct phrasing for an instruction in the body of a plugin's `SKILL.md`, and "You should parse the config file" is the phrasing to avoid, because the body is written in imperative/infinitive form. The YAML frontmatter description takes a different voice: it speaks in the third person ("This skill should be used when...") and quotes specific trigger phrases such as "design an API". Both conventions appear under Writing Style Rules in the component schemas of the create-cowork-plugin skill, in Anthropic's anthropics/knowledge-work-plugins repository.